Choosing a TRES Finance report depends on the goal, whether that is month-end, an audit, tax or reconciliation. Claude Code users with the TRES Finance plugin can get a recommendation for the right report, plus pointers to the relevant tabs, columns and export API types, from the skill called `tres-report-advisor`.